An emergency-dispatch training simulator has a preferred order of backup models, now hard-coded in a chain of if-statements. The team wants to state that order once per request.

A `fallbacks` list does this in server-side fallback, a beta on the Claude API (header `server-side-fallback-2026-07-01` or `server-side-fallback-2026-06-01`). The model values below are placeholders:

```json
"fallbacks": [
  {"model": "<first permitted fallback model>"},
  {"model": "<second permitted fallback model>"}
]
```

The list holds 1 to 3 entries, and a count outside that range returns a 400 error. Entries run in order with one attempt each. Every entry has to be one of the requested model's permitted fallback models. Repeats aren't allowed: each entry must differ from the requested model and from the other entries. That comparison happens after aliases resolve, so an alias can't be used to list the same model twice.